A bakery chain's developer drafts a plan with one private link per shop, twelve in all, so that Claude agents can read each shop's oven-schedule MCP server. He also marks each link as "live" the moment he creates it in the Claude Console.

Both assumptions conflict with how MCP tunnels on Claude Platform work. The feature is in research preview and routes traffic to MCP servers in a private network.

An organization can have up to 10 active tunnels, so twelve active at once exceeds the limit and the plan needs reshaping.

Creating a tunnel also establishes no connectivity. That occurs only once the tunnel stack, deployed inside his network with Helm or Docker Compose, dials in with the tunnel token and a CA certificate is registered. His tracker should mark a tunnel live after both conditions are met.